The Bash edit diff in Claude Code is something Bash commands wait for, and version 2.1.333 improved how long that wait lasts in very large git repositories. The release also set a cutoff. After 8 failed tries with no quick success, Claude Code stops trying the Bash edit diff there for the session.